Recovering from a failed client tool call without guesswork requires two pieces of information: the cause of the failure and a suggested next step. A bare `"failed"` gives Claude neither one. On the Claude API, your code supplies both by writing an instructive error message, such as `"Rate limit exceeded. Retry after 60 seconds."`, in the `content` of the `tool_result` block it returns with `is_error` set to `true`.